The support team at a furniture retailer keeps a shared document of opening instructions and sample question-and-answer pairs. Agents copy pieces of it into their AI application, and each of them ends up with a slightly different version. Their team lead, Amara, wants one reusable set.

The Model Context Protocol (MCP) offers prompts for this. Prompts are one of the three core primitives that an MCP server can expose, next to tools and resources. They are reusable templates that help structure interactions with language models, and system prompts and few-shot examples (sample exchanges that show a model the pattern) are typical contents.

Amara has a developer publish the instructions and sample pairs as prompts on an MCP server. An MCP client discovers them through the `*/list` method for prompts and fetches one with `prompts/get`. That method name differs from the one for resources, which are retrieved with `resources/read`.